The AI Fluency Index, Anthropic's February 2026 study of AI collaboration skills in Claude.ai conversations, relied on 11 separate binary classifiers. Each classifier covered one behavioral indicator, meaning one observable behavior taken to represent AI fluency, and marked it as either present or absent in a conversation. Because the classifiers were separate, a single conversation could show multiple indicators.